An engineer building an internal tool that compares model answers fills a dropdown with every Claude model ID available through AWS. Two entries have "mythos" in their names, and she wonders whether all teams should see them as ordinary choices.

They deserve separate handling. Claude Mythos 5.1 (`anthropic.claude-mythos-5-1`) and Claude Mythos 5 (`anthropic.claude-mythos-5`) are active on Amazon Bedrock's `bedrock-mantle` endpoint, which serves Claude over the Messages API. Both, however, have limited availability, and using either one requires verification. That sets them apart from models such as Claude Fable 5.1 (`anthropic.claude-fable-5-1`), which is open to all Amazon Bedrock customers.

The limited availability is explained at `https://support.claude.com/articles/14604842`, and Amazon Bedrock model access in the AWS console is the place to check criteria for models that are not open. A sensible dropdown labels both Mythos entries "verification required."